`effort-2025-11-24` is a beta header that code migrating from Claude Opus 4.5 to Claude Opus 5.6 should drop. Code coming from Claude Opus 4.1 should drop `token-efficient-tools-2025-02-19` and `output-128k-2025-02-19`. From either starting model, `interleaved-thinking-2025-05-14` also goes. After a request no longer uses any beta feature, send it through the SDK's standard Messages method.